**Six values that describe an agent's web fetching**

Six read-only attributes tell a Terraform user how a Claude Managed Agents agent's `web_fetch` tool is configured. `allowed_domains` and `blocked_domains` are each a List of String. `enabled` is a Boolean, and `max_content_tokens` is a Number. `permission_policy` gives the permission policy for tool execution, while `url_sources` reports which sources contribute URLs that the tool may fetch. The `anthropic_beta_agent` data source in the public beta Anthropic Terraform provider places all six under one path:

```
tools.agent_toolset_20260401.configs.web_fetch
```